Copying text out of a help site, pasting it into a chat, and pasting the corrected version back is how a support team lead has been fixing her company's articles. The site runs on Mintlify, and she would like Claude to work on the pages where they live.

That is possible with the Mintlify plugin, which is listed in the Claude plugin marketplace on claude.com. Besides knowledge of the Mintlify platform, the plugin gives Claude direct access to the user's Mintlify project. The connection runs through Mintlify's MCP server, and through that server Claude can both read the project's content and edit it directly. For the support lead, this means she can ask Claude to correct an article, and Claude can read the existing text and make the edit in the project without her moving content back and forth.